After a machine goes down, a technician needs likely causes in ranked order, each showing its evidence, first check, expected fix and repair path, along with the earlier work orders and close-out notes behind it. The breakdown-diagnosis skill of Claude for Manufacturing supplies these. It also gives a summary of sensor observations (including an empty result), a figures block, a proposed preventive maintenance (PM) plan adjustment and a downtime record. Batch mode adds a bad actor ranking. The Operations command-center page's maintenance section arrives as an artifact for the user to place.